Whether the environment itself constrains an agent's web searching and page fetching in Claude Managed Agents, a beta API, depends on how that environment is configured. Self-hosted environments put no limit on the `web_search` and `web_fetch` tools, and the same is true under `unrestricted` networking. The case that does constrain them is `limited` networking, where both tools fall under the `allowed_hosts` setting.